Multi-tab analysis in Claude in Excel was the example of a complex task given by BCI, one of Canada's largest institutional investors, whose Sr. Director of Digital Transformation & Innovation, Ben Letalik, praised the speed, precision, and capacity of Claude Opus 4.6. Automating complex analysis of unstructured data with minimal prompting, from due diligence to financial modeling, led another customer to call the Opus 4.6-powered Claude in Excel "a significant leap forward." That phrase came from Lloyd Hilton, Head of Hg Catalyst, in Anthropic's February 5, 2026 finance article.